**A colleague told me PanOS MCP only pulls the basic security rules and has nothing for profiles, QoS or DoS. Is he right?**

He's mistaken. The Claude marketplace listing for PanOS MCP, which controls Palo Alto Networks PA-Series firewalls and Panorama with AI, does include `get_security_rules`, but it lists five more tools for policies and profiles alongside it. Security profiles are covered by `get_security_profiles` and `get_security_profile_groups`. The listing also names `get_pbf_rules` for PBF rules, `get_dos_profiles` for DoS profiles and `get_qos_rules` for QoS rules. Security policies are one of the areas the listing says its 117 tools across 16 modules cover.